**Q: Our MCP server exposes a huge directory, and the listing my TypeScript agent gets back looks shorter than it should. Can entries be dropped, and would I know?**

Yes, a large listing can omit children. In the TypeScript Agent SDK, the output of `ReadMcpResourceDirTool`, the tool that lists the direct children of an MCP directory resource, has an optional number called `leftOut`. It reports how many children the listing omitted from the `resources` array.

```typescript
if (output.leftOut) {
  console.log(`${output.leftOut} children not shown`);
}
```

In this snippet `output` is a `ReadMcpResourceDirOutput` value. The `leftOut` field requires Claude Code v2.1.339 or later. Because the Agent SDK's patch number tracks its bundled Claude Code version, that means SDK v0.3.339 or later.